When earlier company research is carried into the final Word report, each topic takes a chart suited to it: TAM sizing beside the total addressable market analysis, competitive positioning with the competitive landscape, market size evolution with the industry overview, customer segmentation with customers and go-to-market, product portfolio with products and services, a timeline with company history, overview charts with the description, and an org chart with management bios when available. The risk assessment instead becomes Investment Thesis & Risks. These pairings come from Task 5 (Report Assembly) of Anthropic's initiating-coverage skill.